**Anthropic's text watermark on four Claude models**

Anthropic's text watermark marks AI-generated text. As announced on November 16, 2026, text generated by Claude Opus 4.6, Claude Opus 4.5, Claude Sonnet 4.5, and Claude Haiku 4.5 carries it on supported platforms. Request parameters matter: if a request to one of these models sets `temperature`, `top_p`, or `top_k` to a non-default value, the text might not carry the watermark.